`recentActivities` is a Common Room Contact property listing the contact's own activities, newest first; it does not hold the activities of the user's team. For a set window, which defaults to the last 60 days, the Common Room plugin's contact-research skill has Claude query the Activity object with `contactId`, `activityTime` and `activityIsUserInitiated` true. Two further properties cover website behavior: `recentWebVisitsNumber` gives the visit total and `recentWebPages` the top 5 pages, both for the last 12 weeks.